The Headless Sample is an official Zoom sample application for the Meeting SDK on Linux, published on GitHub as zoom/meetingsdk-headless-linux-sample. According to the Zoom plugin's `meeting-sdk/linux` skill, it is a modern, TOML-based project with a command-line interface (CLI) and Docker Compose. It demonstrates AssemblyAI integration, Anthropic AI, and production-ready config management.